A team that needs scattered data reconciled into one spreadsheet or dashboard, a brief written from account records or meeting notes, or information gathered into a presentation is describing tasks that Anthropic's product overview lists as common uses of Claude. The list runs from small recurring chores, such as refreshing metrics or consolidating feedback, through first drafts and editing, up to projects as large as an audit. For writing code, the same overview points readers to Claude Code.